**Does Anthropic store my screenshots when Claude uses a computer?**

*I always pictured computer use as Anthropic hosting the session and keeping the screenshots. Wouldn't that rule out zero data retention?*

That picture is wrong: computer use, the tool that gives Claude screenshot, mouse, and keyboard control, is a client-side tool. Screenshots and files are captured and stored in your environment, not by Anthropic. Because your application controls where and how that data is stored, the computer use tool is eligible for zero data retention (ZDR), with restrictions that apply to Covered Models.

Anthropic does process the screenshot images and action requests in real time as part of each API call, and its API data retention terms govern retention for those requests.